**Q: My ngrok URL is different every time I restart it while testing a Zoom chatbot. That's just how the free plan behaves, right?**

Yes. According to the Team Chat troubleshooting guide in the partner-built Zoom plugin (anthropics/knowledge-work-plugins), the URL changes on each restart when ngrok is on the free plan.

Two remedies are listed. One is an ngrok auth token, which gives persistent URLs and is a paid option. The other is to read the webhook URL from an environment variable for flexibility:

```javascript
const WEBHOOK_URL = process.env.WEBHOOK_URL || 'https://YOUR_PUBLIC_WEBHOOK_URL/webhook';
```

Here the app uses `process.env.WEBHOOK_URL` when it is set and falls back to the placeholder address otherwise.